Priya, a backend developer, switches models several times a day, and her list of choices in Claude Code has grown too long to scan by eye. She remembers part of one model's ID but not where the model sits in the list.

Claude Code 2.1.334 added a search box to `/model`, the command that lists the available models. The box appears only when the list has more than 25 models, so a list of 25 or fewer doesn't show it. The search matches both model names and model IDs, which lets Priya type whichever of the two she remembers.

When the search box is present, the `s` key and the number keys need one extra step. She presses ↓ first and then uses `s` or a number.